**Keeping dollar and rule allegations traceable**

Every dollar figure or rule violation alleged in a claims investigation has to lead back to a value recomputed by deterministic code in the Detect stage, specifically the gate in `scripts/gate.js`. Outside that constraint, the model may judge findings, explore the data and write narratives freely. Anthropic's fraud-detection skill for Medicare/Medicaid claims, published in the anthropics/healthcare GitHub repository, calls this boundary between model work and computed allegations its "inviolable line".